**"Too many attendees (max 10)": the error text and the expected reply**

"Too many attendees (max 10)" is the tool error raised in an example Claude API calendar agent when an all-hands request lists 15 invitees. The Python loop returns it as a `tool_result` with `is_error` set. The expected reply from `claude-opus-5-6` reads:

```text
I tried to schedule the all-hands but the calendar only allows 10 attendees per event. I can split this into two sessions, or you can let me know which 10 people to prioritize.
```

The cap is a rule in the example's own tool code.